**I thought `organization_id` was always optional and that any admin key could point it at a sibling org. Why does my `read:connectors` key get a 404?**

Both assumptions need adjusting. On the Get Connector Request endpoint of the beta Connectors API (Claude Enterprise organizations only), reading a different organization is reserved for a `read:compliance_org_data` or `read:org_audit` key created for all of a parent organization's linked organizations. Every other key, including one with `read:connectors`, may pass only its own organization's ID as `organization_id`, and naming another organization returns a 404.

The parameter isn't optional in every case either. A key that has no organization of its own must always include `organization_id`.